**Choosing what Claude sees for chunk 9**

Amira, a data engineer at a research institute, has split a very long study into nine large pieces. She wants Claude to write a short note placing the ninth piece within the study, but the full text won't fit in the context window. She wonders which of the other eight pieces to include.

Contextual retrieval, in which Claude situates each chunk before it is indexed, has a pattern for large documents: send the opening chunks plus the chunks directly preceding the target. For chunk 9 of nine, Amira can provide chunks 1 to 3 along with chunks 7 and 8, leaving out 4, 5 and 6. This selection gives Claude enough to grasp both the structure of the document and the immediate context of the target chunk, and it keeps the prompt from being overwhelmed.